**I set `client_id_metadata_document_supported: true`, but Claude still doesn't send a URL as its `client_id` to my connector's auth server. Isn't that flag enough?**

One flag isn't enough. Claude normally selects a Client ID Metadata Document (CIMD), where its `client_id` is an HTTPS URL that your server fetches, only when the authorization server's RFC 8414 metadata advertises two values together:

```ts
token_endpoint_auth_methods_supported: ["none"],
client_id_metadata_document_supported: true,
```

If either one is missing, Claude normally looks for a `registration_endpoint` instead. Check that `"none"` appears in `token_endpoint_auth_methods_supported`. It's required because Claude's CIMD client authenticates as a public client in that case, so your token endpoint has to accept PKCE-only requests that carry no client secret.